A backend developer joins a team whose software has grown over many years. Changing one function seems to touch a dozen others, and he cannot tell where a safe edit begins or ends.

Augment Code is built for codebases like his. According to Anthropic's guide "Building effective AI agents," Augment Code uses Claude, running on Google Cloud's Vertex AI, to help developers navigate complex codebases with millions of interdependent lines of code. The guide lists it under coding as an example of accelerated development on enterprise systems.

The platform's purpose is to help teams understand sophisticated software systems faster. With that understanding, the guide says, teams write, document and maintain code more efficiently, which covers the three jobs the developer faces once he knows how the parts connect.